**On-call routing sheet: who owns a Claude Console access problem?**

Use this sheet for reports about the Claude Console of Claude Models on Google Cloud (Anthropic managed). Match what the person says, then route the report.

| The person reports | Explanation | Route to |
| --- | --- | --- |
| "I can't sign in with my email." | The Anthropic organization in this offering doesn't accept email sign-in. The entrance is **Open Claude Console** on the Claude page in the Google Cloud console. | Nobody; send directions |
| "I have Claude User, but the console won't open." | Google Cloud IAM controls entry. `roles/claude.user` and `roles/claude.viewer` don't include it. Among the three predefined roles, it takes `roles/claude.admin` on the project. | Whoever manages the project's IAM policy |
| "Google says Access blocked." | Google regards the Claude Console as a third-party app and is blocking it. The page shows a code such as `access_not_configured` or `admin_policy_enforced`. | Google Workspace or Cloud Identity administrator |
| "I never saw the consent screen my colleague saw." | People who sign in with Workforce Identity Federation don't get it. | Nobody |
| "Does my script have to pass the consent screen?" | No. The screen, where Google asks a person to allow the app, is for the Claude Console only. API and SDK calls from your own code are outside it. | Nobody |

For "Access blocked" reports, ask the person to read the whole page. It can carry a message from the administrator or offer a way to request access. The person stays unable to use the Claude Console until that administrator allows the app.